Amazon Bedrock offers Claude Mythos 5.2 under three conditions. The organization must be verified through one of Anthropic's verification programs, such as the Cyber Verification Program. The request must go to the `bedrock-runtime` endpoint, the only Bedrock endpoint with this model. Finally, the model is identified by an inference profile ID, for example `global.anthropic.claude-mythos-5-2`.